**Q: I'm brand new to Claude for Teachers. If I ask it to differentiate my civics lesson and forget to say which levels I want, what is supposed to happen?**

Rule R8 of the social studies reference in Anthropic's `k12-lesson-differentiation` skill tells Claude to ask one combined question before generating anything when tier scope is not specified. The question reads:

> "I'll differentiate this into below / at / above grade-level tiers — are those the right three? And any specific learner needs I should know about (ELL students, IEP accommodations, reading levels)? If not, I'll apply UDL defaults (sentence stems and vocabulary support across all tiers)."

When the teacher has already specified the scope, Claude is told to skip the question, apply the defaults silently and proceed.